A fund administrator's workbook has four tabs: a summary, some notes, a fee table and the list of address owners. She asks which tab will be read when she loads the file into TRES Finance, and whether blank space below her data will cause trouble.

When an XLSX workbook has multiple sheets, the `tres-import-contacts` skill in the TRES Finance plugin for Claude Code looks for one named "Contacts", ignoring case. If no sheet has that name, it uses the first sheet. In her workbook the first tab is the summary, so she should name the address tab "Contacts". Blank rows are handled too. The skill reads workbooks with the Python library openpyxl, which sometimes reads extra `None` rows at the bottom of a sheet, so any row whose cells are all `None` or empty strings is skipped.